**Q: I run identity governance. Does Linx Security handle only employee accounts in Claude, or agents too?**

Agents too. Linx Security integrates with the Claude Compliance API to govern access across human, non-human, and agent identities in Claude. It delivers visibility, risk detection, access reviews, and least-privilege enforcement, meaning identities are held to only the access they need.

The Compliance API is the interface that security and compliance platforms build on to monitor Claude activity, and it is available to Claude Enterprise plans and Claude Platform customers. In a Claude Enterprise organization, the Primary Owner alone can enable it and can create a key covering every linked organization, while Owners can create keys limited to their own organization. Use the Linx Security setup guide to connect.